`ZoomVideoSDKSessionLeaveReason` is the enum of session leave reasons in the Zoom Video SDK for Windows. The API reference in the partner-built Zoom plugin (anthropics/knowledge-work-plugins) lists six values, each beginning with the prefix `ZoomVideoSDKSessionLeaveReason_`. Three of the names mention the host, two mention a timeout, and the last is `Default`.

```cpp
enum ZoomVideoSDKSessionLeaveReason {
    ZoomVideoSDKSessionLeaveReason_EndByHost,
    ZoomVideoSDKSessionLeaveReason_HostEndForAll,
    ZoomVideoSDKSessionLeaveReason_KickedByHost,
    ZoomVideoSDKSessionLeaveReason_Timeout,
    ZoomVideoSDKSessionLeaveReason_SessionIdleTimeout,
    ZoomVideoSDKSessionLeaveReason_Default
};
```